Every Monday, the head of growth at a toy company has to tell the rest of the team how last week's one-off promotions did and how the automated message series are performing. He would like to ask those questions in ordinary words.

The company uses Attentive, and the Attentive MCP server connects that account to Claude and other AI assistants. Reporting is one of the key features on its Claude marketplace listing: users can query campaign and journey performance using the metrics available for their account. Journeys are Attentive's automated programs, built from templates or supported triggers.

He can therefore ask about both campaigns and journeys. The condition is that his queries use the metrics available for his own account. Among the listed tools is `get_campaign_metrics`.